The developer of a retailer's internal help bot keeps seeing the same ticket: "My claude.ai message was blocked, so I sent a fixed version underneath, and that was blocked too." The bot needs a correct answer.

These blocks come from Inference hooks, the Claude Enterprise feature that asks the organization's AI security server (its own verdict service) to allow or deny prompts before inference. A corrected copy sent as a new message leaves the original in the conversation, and each request includes that whole conversation.

In claude.ai, including Claude Desktop and the mobile apps, the bot should tell users to edit the denied message itself, or an earlier one. Starting a new chat works too. Attachments need attention: on the web and in Claude Desktop, an edit resends the message's attachments unless the user removes them.